Execution order under parallel tool use is the developer's decision. The Claude API can deliver several `tool_use` blocks (individual tool requests) in one assistant turn, and it does not dictate how they are run. Options include launching them concurrently with `Promise.all` or `asyncio.gather`, working through them sequentially as they appear, or mixing both approaches to suit the tools. Two tools are exceptions: batched calls from the computer use tool and from the browser use tool have to be run sequentially.